**Self-test: sizing and shaping a Claude content moderation system**

Answer each item before reading the response under it.

**1. A forum expects very heavy traffic and has a tight budget. What should steer its choice of Claude model?**
The size of the data. Where cost is a concern, a smaller model such as Claude Haiku 5.5 is an excellent choice because it is cost-effective.

**2. How far apart are the models at 1 billion posts per month?**
Anthropic estimates $3,610 USD per month on Claude Haiku 5.5. Claude Opus 5 and Claude Opus 4.8 each come to $180,500 USD per month. Real bills might differ from these figures.

**3. Where does the figure of 28,600 MTok come from?**
MTok stands for a million tokens. One billion posts of 100 characters make 100B characters, and at the assumed 1 token per 3.5 characters that is 28.6B input tokens a month.

**4. How much of each monthly total is input?**
On Claude Haiku 5.5, input accounts for $2,860 of the $3,610. On Claude Opus 5 or Claude Opus 4.8, it accounts for $143,000 of the $180,500. These too are estimates.

**5. The forum wants to block the worst posts without blocking borderline ones. Must Claude's verdict be yes or no?**
No. The developer can define several categories that represent risk levels and use them to set how aggressive moderation is. One such policy blocks high-risk queries automatically and flags for human review the users who have many medium-risk queries.